**HTTP-based Java MCP servers and standard output logging**

An HTTP-based Model Context Protocol (MCP) server written in Java can log to standard output (stdout) safely, because that output does not interfere with HTTP responses. This sets it apart from a STDIO-based server, where stdout is off limits: writing there corrupts the JSON-RPC messages and breaks the server. The rule against `System.out.println()` and `System.out.print()` therefore applies to STDIO servers, and a Java server that communicates over HTTP is not bound by it.